**Q: Which line items are in the financial table of S&P Global's Corp Dev tear sheet?**

The Financial Summary in the Corporate Development (Corp Dev) tear sheet from S&P Global's tear-sheet skill displays three fiscal years. It is similar to the version in the skill's IB/M&A profile but adds emphasis on R&D and capital efficiency. It has ten rows:

- Revenue
- Revenue Growth %
- Gross Margin %
- EBITDA
- EBITDA Margin %
- R&D Expense
- R&D as % of Revenue
- Capex
- Free Cash Flow
- FCF Conversion (FCF/EBITDA)

FCF stands for free cash flow, so the last row divides free cash flow by EBITDA. The metric column is labeled "Metric ($M)".